Anyone looking for a way to delete an agent in Claude Managed Agents (beta) will not find one. The closest operation is a permanent archive, `POST /v1/agents/{agent_id}/archive`, called ArchiveAgent. Five other tasks have endpoints. Seeing all agents is `GET /v1/agents` (ListAgents), and reading one is `GET /v1/agents/{agent_id}` (GetAgent). A new configuration is saved with `POST /v1/agents` (CreateAgent), an existing one is changed with `POST /v1/agents/{agent_id}` (UpdateAgent), and its versions are read with `GET /v1/agents/{agent_id}/versions` (ListAgentVersions). That brings the total to six.